**`always_awake` and `thread`: when a write returns `400`**

`always_awake` keeps Claude from stopping reading a Slack channel on its own, and `thread` starts a session under new top-level messages. Neither Claude Tag reply mode is guaranteed. A given channel might not offer `always_awake`, while `thread` can be missing for the organization or for the channel. The Claude Tag API (beta, Claude Enterprise organizations) returns `400` when a request sends a mode that isn't available there, unless the channel already stores that mode.